**Q: I came across something called HireOtto Marketing Skills in the Claude marketplace. What is it, and which platforms does it cover?**

HireOtto Marketing Skills is a plugin listed in the Claude marketplace, and its maker is HireOtto. It supplies marketing workflows for five platforms: Google Ads, LinkedIn Ads, GA4, Search Console and Google Tag Manager. Nine marketing skills come with the plugin. Among them are `google-ads-daily-ops`, `google-ads-account-health`, `google-ads-weekly-optimization`, `ga4-performance-review`, `conversion-tracking-validator` and `gtm-tracking-implementation`. Someone who runs ads on both Google and LinkedIn will find both ad platforms named in the plugin's coverage, next to GA4, Search Console and Google Tag Manager.